Clear benefits that justify the added cost are Anthropic's condition for adopting a multi-agent architecture, one in which several LLM agents with separate contexts share a task. Its January 23, 2026 article "Building multi-agent systems: When and how to use them" advises keeping such designs for those cases only. In the same passage Anthropic adds that developers can also have managed infrastructure handle this for them, and it names multiagent orchestration in Claude Managed Agents as the place to look.